At a small software studio, the only backend developer is starting to set up federated identity for the studio's Claude API organization. He wants to register an issuer, but first he wants to check whether a former colleague already registered one.

Both tasks use the federation issuers collection, part of the Claude API's Federation endpoints for workload identity federation (WIF). The path is the same and the HTTP method decides the operation:

```
GET  /v1/organizations/federation_issuers
POST /v1/organizations/federation_issuers
```

`GET` is List Federation Issuers, which shows him what exists. `POST` is Create Federation Issuer, which adds a new one. Each call requires an OAuth access token with the `org:admin` scope. He can obtain it from `ant auth login --scope org:admin` or from a workload identity federation rule. An Admin API key is not accepted for either call.